`skills/meeting-sdk/references/android.md` is a file in the Zoom plugin, a Claude plugin for planning, building and debugging Zoom integrations. The plugin lives under `partner-built/zoom-plugin` in Anthropic's knowledge-work-plugins GitHub repository. Titled "Meeting SDK (Android) Pointers", the file describes its own job as providing a stable link target for Android Meeting SDK questions. Its "Start here" entry sends readers to `../android/SKILL.md` before anything else.